**First ask who uses Claude**

Two sister companies hit the same snag: their Azure subscriptions pass Anthropic's access check, yet no connection results. One uses Claude only for staff expense summaries. The other sells a résumé-builder whose customers use Claude inside it. Both are tempted to wipe the Azure setup and begin again.

Neither should. When Claude Platform's Verification Portal verifies an Azure subscription but doesn't link it, access was verified, so the setup in Azure stays as it is.

After that their paths split. The résumé company's own customers use Claude through its product, so it must not link again and should contact its account team. The expense-summary company goes by the specific message that the portal shows, such as "This subscription couldn't be linked".